**Offering an MCP server's tools to Claude from Kotlin**

A Kotlin Model Context Protocol (MCP) client rebuilds each tool from `mcp.listTools()` in Anthropic SDK form before Claude can use it. The schema's type, properties and required list are carried over. When `properties` is null, `EmptyJsonObject` stands in, converted by the same `toJsonValue()` helper from `JsonObject` to `JsonValue`. The builder for this step is `Tool.InputSchema.builder()`, and the finished `Tool.builder()` result is wrapped in `ToolUnion.ofTool(...)`. The example targets protocol version 2025-11-25, the one the latest stable Kotlin SDK supports, so servers accepting only 2026-07-28 are out of reach.

```kotlin
Tool.InputSchema.builder()
    .type(JsonValue.from(tool.inputSchema.type))
    .properties(tool.inputSchema.properties?.toJsonValue() ?: EmptyJsonObject.toJsonValue())
    .putAdditionalProperty("required", JsonValue.from(tool.inputSchema.required))
    .build()
```